A help desk manager keeps getting tickets caused by tool servers that developers wire up on their own. The company supplies no central servers, so he considered adding a dummy entry just to trigger a lockdown.

Claude Desktop on 3P has a direct key: `strictPluginOnlyCustomization`. When its list holds `"mcp"`, Code sessions receive Claude Code's `strictPluginOnlyCustomization` set to `["mcp"]` as managed policy. The session then doesn't load MCP servers that users define on Claude Code's side, in `~/.claude.json`, in a project's `.mcp.json` or with `claude mcp add`, even if `managedMcpServers` lists no server.

The key requires Claude Desktop 19.56994.0 or later. He should update all devices first, because on an earlier version the key can turn off other settings. A separately deployed Claude Code policy can replace it.